**Q: Our `.env` has no workspace retention line at all, so I can skip that part of the self-hosted Claude Managed Agents restore, right?**

No. Before sandboxes start after a database restore, set the value to `0` in the files of the release you are starting, even if they lack the line. Otherwise idle sessions can lose `/workspace` at the start.

On Docker Compose the setting lives in `.env`:

```
CMA_SANDBOX_WORKSPACE_KEEP=0
```

On Kubernetes it is `dispatcher.retentionDays` in each sandbox values file. If you normally set a value, write it down first so you can put it back later.

Check your shell as well. A `CMA_SANDBOX_WORKSPACE_KEEP` exported in a terminal overrides `.env`. In that case note the exported value instead, and unset it in the terminal you used to start the servers.